**Following delegated work in a single trace**

Delegation does not split a Claude Agent SDK trace into pieces. A parent agent that hands a task to a subagent with the Agent tool produces one trace containing both agents' activity. To locate the subagent's model requests and tool calls, recorded as `llm_request` and `tool` spans, find the Agent tool call that spawned it and expand the child span for its execution. In the beta tracing scheme that child is called `claude_code.tool.execution`.